**A Managed Agents call is marked "allow" in my state map. What stops it from being executed again after it has been answered?**

Its result event does. In Anthropic's TypeScript reference loop for Claude Managed Agents, a result overwrites whatever state the call had and marks it `"closed"`, and a closed call gets no further step. Each result type names its call through a different field:

```typescript
case "user.custom_tool_result":
  states.set(event.custom_tool_use_id, "closed");
  break;
case "agent.tool_result":
  states.set(event.tool_use_id, "closed");
  break;
case "agent.mcp_tool_result":
  states.set(event.mcp_tool_use_id, "closed");
  break;
```

`states` is a map from call ID to state. These writes are unconditional, so an earlier `"allow"` or `"deny"` is simply replaced.